`gcloud auth application-default login` is the sign-in command for local development against Claude Models on Google Cloud (Anthropic managed), the Anthropic-operated Claude API reached through a Google Cloud project. It supplies Application Default Credentials, from which the platform's SDK clients (in beta) get a Google access token. Code running on Google Cloud uses its attached service account instead, and a key file is named with `GOOGLE_APPLICATION_CREDENTIALS`. Google's Workload Identity Federation and service account impersonation also work through Application Default Credentials. Whichever identity makes the calls needs `roles/claude.user` on the project.

```
gcloud auth application-default login
```